A learning-and-development coordinator at a logistics firm has been asked by her director for a picture of how staff are getting on with their Claude training courses. She would rather not email every colleague to ask how far they have got, and she wants something her IT team can call from a script.

The Claude API has an organization endpoint for this, named List Academy Enrollments. It lists the Academy Enrollments of the organization's members, and each Academy Enrollment shows a member's progress in one Claude Academy course. Because the list covers the organization's members, it addresses her director's question about staff progress.

Her IT team sends a GET request to this path:

```
GET /v1/organizations/academy/enrollments
```

The method is GET, and the path begins with `/v1/organizations`, followed by `/academy/enrollments`.